**We build agents on the API platform, and one vanished last week. Is there a trail showing whether it was archived or deleted?**

There is. The Compliance API endpoint `GET /v1/compliance/activities` uses three types for an agent's lifecycle on the API platform: `platform_agent_created` when an agent is created, `platform_agent_archived` when one is archived, and `platform_agent_deleted` when one is deleted from the platform. Archiving and deletion are therefore distinct activities. All three identify the agent through `agent_id`, a string that looks like "agent_01HX...". Filter on the archived and deleted types, match `agent_id` to your missing agent, and read `actor` to learn who did it.

```
GET /v1/compliance/activities?activity_types[]=platform_agent_archived&activity_types[]=platform_agent_deleted
```